**A teammate added blank margins so our 924×1307 scans become 924×1316 before upload to the Claude API. He says it keeps the coordinates honest. Is that step needed?**

Remove it. Once you have resized an image to fit the model's limits, send it as it is and leave padding to Claude. Every image, whether resized or not, gets extended on the server to the next multiple of 28 pixels, which is where 924×1316 comes from.

Your teammate's worry about coordinates doesn't apply. Claude adds the padding along the bottom and right edges, while the origin `(0, 0)` sits at the top-left corner, so the origin stays put. Points and boxes that Claude returns already match the 924×1307 file you uploaded.